A ticket at a construction-estimating service was closed as "done." An engineer had repeated a failed disconnect three days later, received `200`, and seen an empty list in the response.

That result doesn't show that the cleanup finished. The original failure was a `503` from the Claude API's unlink endpoint, `POST /v1/user_profiles/{id}/unlink`, in Linked billing (Claude Platform OAuth, a beta that can change). Once more than a day has passed, a repeat can return `200` with `revoked_connection_ids` empty. The late repeat doesn't revoke what's left of the connections that the failed request ended, so they can keep OAuth tokens or billing access.

The engineer should reopen the ticket and send a revocation request to `auth.claude.com` for each `connection_id` stored before the failed request. Those requests work at any time and end what remains.